# `authentication_failed` for a revoked or expired OAuth token

`authentication_failed` is the structured error code that Claude Code's non-interactive mode (`-p`) and the Agent SDK report when an OAuth token has been revoked or has expired. The accompanying text differs from the interactive `Please run /login` wording and takes one of three forms:

```text
Failed to authenticate: OAuth token revoked. Please log in again or contact your administrator.
Failed to authenticate: OAuth token revoked. Set CLAUDE_CODE_OAUTH_TOKEN to a new token from `claude setup-token`, or unset it and run `claude auth login`.
Failed to authenticate. API Error: 401 OAuth access token has expired ...
```